**Claude Code across Money Forward's IDEs**

Claude Code is used by Money Forward engineers for full feature implementations, large-scale refactoring, pull request review automation and automated onboarding. Anthropic's case study says its architecture, based on a command-line interface (CLI), proved essential for the company's diverse ecosystem of integrated development environments (IDEs). Engineers can use it with WebStorm, JetBrains IDEs, RubyMine and VS Code without changing their preferred tools.